**Q: We installed the Claude GitHub App a while ago. I assumed that if it ever needs more access, it just gets it automatically. Is that right?**

No. The Claude GitHub App's permission set can change, sometimes before the features that need the change arrive, but a new permission doesn't take effect on its own. When the app asks for access it didn't previously hold, GitHub prompts the account owner for approval. For an install at the organization level, that prompt goes to an organization owner. Until someone approves, your installation stays on its earlier permissions.

Take Actions access moving from read to write as an example. With read, the app can only view workflow runs and logs. With write, it can also re-run workflows, so GitHub asks the owner to sign off first.